"I know we had a store for the spring campaign, but it isn't in the results." Dana, a marketing engineer, calls the Claude API to see her team's memory stores and finds that one a colleague archived is missing.

This is the default behavior of the beta List Memory Stores endpoint, `GET /v1/memory_stores`: archived stores are left out unless the request asks for them. The optional boolean query parameter `include_archived` controls it, and its default is `false`. Setting it to `true` brings archived stores into the results:

```bash
curl 'https://api.anthropic.com/v1/memory_stores?include_archived=true' \
    -H 'anthropic-version: 2026-10-21' \
    -H 'anthropic-beta: agent-memory-2026-07-22' \
    -H "Authorization: Bearer $ANTHROPIC_API_KEY"
```

When Dana only cares about stores that have not been archived, she can omit the parameter.